**Sequencing end-customer ZDR when traffic runs through a cloud provider**

*Project lead:* We use Claude through a cloud platform and want our end customers to apply to Anthropic for zero data retention (ZDR). My plan: accept the terms, then create everything from the cloud account. Anything wrong?

*Answer:* Two things. Contact your account team before accepting the Platform Zero Data Retention terms, because they might need to set up access first. Also, the cloud account doesn't take over profile management. User profiles and enrollment links, the links customers apply from, are still created from an organization on the Claude API. That organization must be set to **Customer use** and be without HIPAA readiness; if you have none, your account team can be asked about that as well.